A note-taking app renders each part of Claude's reply as its own card. Its raw HTTP client pours everything into one string, so it cannot tell where a part begins or ends.

The Claude API's raw Server-Sent Events (SSE) stream marks those boundaries. A reply is made of content blocks, and content block events carry an `index` for the block they concern. A text block opens empty and later closes with the same index:

```
event: content_block_start
data: {"type":"content_block_start","index":0,"content_block":{"type":"text","text":""}}

event: content_block_stop
data: {"type":"content_block_stop","index":0}
```

The app can create a card keyed by `index` on `content_block_start`, reading the kind from `content_block.type`. The empty `text` there is expected, because the words come in `content_block_delta` events that also carry `index`. On `content_block_stop`, the card with that index is marked complete.